Every time her garden-planning app gave a shaky suggestion, Mei added another block of rules to the prompt she sends to Claude. It now holds detailed criteria for raised beds, containers, in-ground rows, trellises and greenhouses, and the suggestions have not become sharper.

Packing detailed criteria for many options into one prompt is a pitfall when building with Claude: the model might get distracted trying to consider all the pros and cons of each option at once. More criteria in the same request do not remove that risk. Mei can move to a parallelization workflow instead. She cuts the giant prompt into five smaller ones, each evaluating a single growing method, sends them to Claude simultaneously, and finishes with one request that compares the five results.